**Q: `api_error`, status 500. Whose fault is that, mine or Anthropic's?**

It's on Anthropic's side. When the Claude API returns HTTP 500 Internal Server Error with the type `api_error`, the cause is either a temporary Anthropic service issue or a bug in API processing. Compare that with a 400 `invalid_request_error`, which points to the format or parameters of your request and is not retryable.

A 500 is retryable. Repeat the call with exponential backoff, waiting progressively longer between attempts. If you use one of the Anthropic SDKs, 5xx responses are already retried this way automatically, with `max_retries` set to 2 by default.